Mitochondrial reads are not kept by default in the ATAC-seq pipeline that the bio-research plugin (anthropics/knowledge-work-plugins) documents, because `--keep_mito` starts out false. The mitochondrial chromosome is taken to be called chrM unless `--mito_name` gives another name. For consensus peaks, meaning peaks merged across replicates, the minimum replicate count is 1 until `--min_reps_consensus` changes it. These defaults are the ones the plugin's reference lists for nf-core/atacseq version 2.1.2.